A commercial litigator has months of depositions, invoices and emails in a dispute over an unfinished construction job. With discovery closing soon, she needs to see what she can prove and what she still lacks.

The civil element chart mode of the `/claim-chart` skill, in the litigation-legal plugin of Anthropic's claude-for-legal repository, is meant for this task:

```
/claim-chart --civil
```

It maps the elements of a cause of action, or of an affirmative defense, against the evidence. Two outputs matter most. One is a chart that says what evidence goes with what element, with every cell pin-cited to an exact location. The other is a gap list that tells the attorney what is missing, and the skill treats gap detection as its priority output. To start, the mode requires the cause of action or defense and the side she represents. The result is a draft for her review.